**Managing Claude Code scheduled tasks when the CLI command is blocked**

Two obstacles in Claude Code have a web workaround: working from inside a cloud session, where the scheduling command is unavailable, and having a CLI sign-in that doesn't meet the command's login requirement. In either case, go to claude.ai/code/routines to set up and manage cloud scheduled tasks, a research preview feature. This works only if your account there is on Pro, Max, Ultra, Team, or Enterprise and your organization's roles and settings allow it. The CLI command that the web page stands in for is `/schedule`.